**Pre-release checklist for a PHP client that tails Managed Agents sessions**

Run through these items before shipping code that reconnects to a Claude Managed Agents session (beta) with the PHP SDK. "Tailing" means reading the session's live event stream in a loop.

**1. Does every `streamStream()` call, including the reconnect, pass a streaming transporter?** Build it with `$streamingClient = new GuzzleHttp\Client(['stream' => true])` and pass `requestOptions: ['transporter' => $streamingClient]`. The buffered PSR-18 client that PHP uses by default never returns on this open-ended stream.

**2. Is there a single record of handled events?** One array, keyed by event ID, should be seeded from the history after the stream is open and then extended in the live loop.

```php
$seenEventIds = [];
foreach ($client->beta->sessions->events->list($session->id)->pagingEachItem() as $event) {
    $seenEventIds[$event->id] = true;
}

foreach ($stream as $event) {
    if (isset($seenEventIds[$event->id])) {
        continue;
    }
    $seenEventIds[$event->id] = true;
    // handle the event here
    if ($event->type === 'session.status_idle' && $event->stopReason->type !== 'requires_action') {
        break;
    }
}
$stream->close();
```

**3. Is each new ID recorded before the event is handled?** In the listing, the assignment comes directly after the skip test.

**4. Does the exit test check the stop reason as well as the event type?** The loop leaves on `session.status_idle` only when the stop reason is something other than `requires_action`.

**5. Is the stream closed?** `$stream->close()` belongs right after the loop.

**6. Do custom tools respect permissions?** When an `agent.custom_tool_use` event asks your code to run a tool, its `evaluated_permission` governs the next step. For `ask`, obtain confirmation and run the tool afterwards. For `deny`, skip execution and send nothing back for that call.